A designer building the page template for an equity report needs to know how many image slots to reserve in each part of the document.

The initiating-coverage skill, part of the equity-research plugin in Anthropic's anthropics/financial-services repository, organizes the 25 required charts of Task 4 (Chart Generation) by the report section where they belong. Investment Summary has 1 chart. Financial Performance has 6. Company 101, which covers items such as the company timeline, organization and products, has 7. Competitive & Market has 2, Scenario Analysis has 2, and Valuation has 7.

Those six groups add up to 25. Company 101 and Valuation need the most space, with Financial Performance close behind. Up to 10 optional charts can be added beyond this set, and Task 5 (Report Assembly) embeds every chart that is created.